Oluwaseun builds software for a chain of gyms. The membership data sits behind a cloud service's API, and he wants Claude to reach it. His first instinct is to run something on his own laptop, but he asks what Anthropic's tooling would suggest by default.

In the `mcp-server-dev` plugin, the `build-mcp-server` skill treats a remote streamable-HTTP server as the default recommendation for anything that wraps a cloud API. Oluwaseun's membership service falls in that category. The skill scaffolds this path inline, with no handoff to another skill.

It is a default among four possible paths, and the skill recommends one only after asking what is being connected, who will use it, how big the action surface is and whether in-chat UI is needed. The other paths are an MCP app, MCPB and a local stdio prototype.